The Salesloft integration for Claude, which brings a user's live Salesloft data into Claude, includes five search tools among the 14 tools on its Claude marketplace listing. They are `search_accounts`, `search_conversations`, `search_opportunities`, `search_people` and `search_users`. Each name starts with the prefix `search_` and ends with a plural noun.